**Release checklist for a package that calls Claude from Node.js, Bun and Deno**

Work through this list before shipping code built on the Anthropic TypeScript SDK (`@anthropic-ai/sdk`). The examples assume a proxy at `http://localhost:8888`.

**Networking**

- [ ] The Node.js build depends on `undici` 7, installed with `npm install undici@7`. Version 8's `ProxyAgent` is incompatible with the built-in `fetch` on Node.js 22 and 24, and the SDK uses that `fetch`.
- [ ] The Node.js client receives the agent as a dispatcher:

```typescript
import * as undici from "undici";

const proxyAgent = new undici.ProxyAgent("http://localhost:8888");
const client = new Anthropic({ fetchOptions: { dispatcher: proxyAgent } });
```

- [ ] The Bun client passes a plain URL string: `fetchOptions: { proxy: "http://localhost:8888" }`.
- [ ] The Deno entry point imports with `import Anthropic from "npm:@anthropic-ai/sdk"`.
- [ ] The Deno client builds `httpClient` from `Deno.createHttpClient({ proxy: { url: "http://localhost:8888" } })` and passes `fetchOptions: { client: httpClient }`.

**The `fetch` function**

- [ ] Each target defines a global `fetch`, which the SDK needs by default.
- [ ] Any substitute implementation is either assigned to `globalThis.fetch` or passed as `new Anthropic({ fetch })`.

**Tracing**

- [ ] If we expect traces, the application registers an OpenTelemetry tracer provider. That registration is the condition under which the SDK emits spans.
- [ ] Dashboards assume one span for every request that the SDK sends.